Adding users to the directory of one site in Zoom Phone takes no separate site scope. "Add users to a directory of a site" and "Add users to a directory" both call for `phone:write:directory:admin` or `phone:write:directory:master`. Deletion works likewise with `phone:delete:directory`, and listing, whether general or by site, uses `phone:read:directory`, again suffixed `:admin` or `:master`. These six endpoints make up the Dial by Name Directory group in the granular OAuth scopes reference of the partner-built Zoom plugin for Claude (anthropics/knowledge-work-plugins).